Meeting preparation, follow-up drafts, portfolio reviews for rebalancing, estate and tax briefs, and compliance checks can all be produced from data an advisor keeps in a custodian, a CRM (customer relationship management system), and planning platforms. The Claude marketplace lists a plugin that does these tasks "using data from your custodian, CRM, and planning platforms." That plugin is Financial Advisors.